**Missing parameter, missing resource or too much data?**

Leaving out a required parameter, or sending a malformed request, earns a 400 from Claude Managed Agents (beta), labeled `invalid_request_error`. Asking for something that does not exist, such as a session ID that matches no session, is a different problem and comes back as a 404 with `not_found_error`. When the trouble is sheer size, because the request body exceeds the maximum allowed, the status is 413 and the inner error type is `request_too_large`.